The Fourthwall plugin for Claude, which lets users sell custom products online or run a campaign, lists ecommerce tools on its Claude marketplace page. They include `ecommerce_activate-promotion`, `ecommerce_add-design-region`, `ecommerce_add-draft-colors`, `ecommerce_add-draft-sizes` and `ecommerce_apply-draft-to-product`. Each name starts with the prefix `ecommerce_`, followed by words joined with hyphens.